Developers who want workflow development tooling inside Claude Code can find a toolkit for that purpose among the plugins of the Claude marketplace. It bundles specialist agents, skills run as slash commands, and a hook for loading Output SDK conventions. The plugin's name is Output.ai, and it appears with the heading "Workflow development tools".